Last quarter, Sofia's operations team rolled out several integrations and add-ons in the company's Anthropic organization. To learn which ones people touch, she has been sending around a survey that few colleagues answer. She would like her Rust internal portal to pull the activity directly.

Two beta analytics methods in the Anthropic Rust SDK fit, one for connectors and one for plugins:

```rust
// connector_params: ConnectorListParams
client.beta().organization().analytics().connectors().list(connector_params)

// plugin_params: PluginListParams
client.beta().organization().analytics().plugins().list(plugin_params)
```

The first sends `GET /v1/organizations/analytics/connectors` and, when awaited, returns `Page<BetaAnalyticsConnectorActivity>`. The second sends `GET /v1/organizations/analytics/plugins` and returns `Page<BetaAnalyticsPluginActivity>`. They are separate resources with separate parameter and result types, so Sofia's portal makes both calls to cover connectors and plugins.